An engineer on a translation agency's workflow tool is drafting custom functions named `list_guides` and `open_guide` so that Claude can browse the agency's style guides and run a terminology checker. It feels like a lot of plumbing for reading files.

Agent Skills already give Claude a way in. Skills run in a code execution environment where Claude has filesystem access, bash commands and code execution capabilities. Each Skill exists as a directory on a virtual machine, and Claude works with it using the same bash commands a person would use to navigate files. For a Skill directory called `style-guides`, reading the instructions looks like this:

```bash
cat style-guides/SKILL.md
```

On the Messages API with a supported model such as `claude-haiku-4-5-20251001`, the engineer includes the code execution tool, because the Skills run in its container, and lists each Skill's `type` and `skill_id` in `container.skills`.